While estimating long-term storage for a crossword-generating service, an engineer asks how long safety review files will pile up in the company's AWS bucket if nobody touches a setting.

With customer-owned storage on Amazon S3 in Enterprise Frontier Safeguards (beta), Safety Case files and your team's responses expire after 2,555 days by default, about 7 years. The number is adjustable in the setup file from the Claude Console's **Create in AWS** step: `ReviewExpiryDays` in the CloudFormation template, or `review_expiry_days` in the Terraform file. The ceiling is 9,999 days.

If the estimate tempts him toward a short period, one rule matters: a file expires whether or not its review is complete. He should ask his Anthropic account team before setting a low number. Summaries expire after 28 days if that's sooner, and expired files stay for a time as earlier versions.